An insurance-claims app lets a customer upload photos while a repair estimate is calculated in the background. A customer sends a picture of a dented door just before the estimate finishes. The app appends the picture as one `user` message and the estimate as the next, and the request fails with `` `tool_result` blocks must come before other content ``.

The estimate is a late result under async tools in the Claude Messages API: a `tool_result` block for a call that was first answered with a running result. The picture sits in its own `user` message right before that result, and it counts as content that comes first.

Two fixes apply in this arrangement. The developer can move the picture after the results, or drop it. Since the claim depends on the photo, moving it is the fitting choice here. An automatic "still calculating" note in the same position could simply be dropped.